Less administrative work and more time for paid work is the benefit that Bonsai pitches to freelancers, solopreneurs and consultants in the Claude marketplace. The method is to handle client work by making plain-language requests to Claude, such as "Add Alex Rivera at Acme as a contact." Those requests can cover every stage between a first lead and a final invoice. They become possible after the user connects Bonsai to Claude with the Bonsai plugin.